The gap-surfacer skill in Anthropic's claude-for-legal regulatory-legal plugin does not count entries of `gap_type` `watch` (forward-looking items) or `comment-decision` (pending choices on filing a comment) as compliance gaps. It calls them tracking artifacts for pre-rule items, produced by the watch skill and the comments skill. Claude is told to place them in their own bucket of the status report, so counsel can quickly separate what must be fixed before a regulator notices from what only needs watching.